**How to import a workspace into `anthropic_beta_workspace` and set its transcript storage**

These steps use the Anthropic Terraform provider (public beta) to bring an existing workspace under the `anthropic_beta_workspace` resource.

1. Check whether `anthropic_workspace` already manages the workspace. Both types manage the same workspace, and only one should be used for it. To move it, add a `removed` block with `lifecycle { destroy = false }` for the old address and an `import` block for the new one. Before Terraform 1.7, run `terraform state rm` on the old address and `terraform import` on the new one.

2. Choose among the three optional attributes of `inference_data_privacy.transcripts_storage`, which controls where copies of transcripts and cases (Anthropic's safety findings about the transcripts) go. They are `external`, `internal` and `none`. This configuration uses `external`:

```terraform
resource "anthropic_beta_workspace" "example_beta_workspace" {
  name  = "Workspace Name"
  betas = ["efs-2026-10-01"]
  inference_data_privacy = {
    transcripts_storage = {
      external = {
        external_storage_id = anthropic_beta_external_storage.example_beta_external_storage.id
      }
    }
  }
}
```

3. Confirm the form of the storage ID. The optional string `external_storage_id` takes the External Storage ID, which begins with `estrg_`. Through Claude Platform on AWS, a storage with `provider_config.type` equal to `aws` uses its bucket ARN as the ID, written `arn:<partition>:s3:::<bucket_name>`, with `<partition>` being the partition of the bucket's region.

4. To import from the command line, pass the resource address and the workspace ID to `terraform import`:

```shell
terraform import anthropic_beta_workspace.example_beta_workspace '<workspace_id>'
```